**I'm new to evals and writing my first runner for a Claude app. What fields go on each line of `results.jsonl`?**

In the layout used by `/claude-api build-eval`, every line is a single JSON object describing one case. It contains:

- `prompt_id`, the case's identifier
- `prompt`, the full prompt text
- `tags`, an ordered list of labels
- `stop_reason`
- `status`, which is `ok` or `truncated`
- `grade`, the score for the case
- the side-channel metrics you chose to track, such as `latency_s` or `usage`
- `model`, taken from the response

Side-channel metrics are measurements recorded alongside the quality grade. Write each row as soon as its case completes, so that a crash mid-run doesn't lose the cases that already finished.